How many times does `await` appear when an async client sends a Messages request, prints a header with the body, and parses the result? In the `anthropic` Python SDK 0.x it appeared once; in 1.x it appears three times: on the request, on the text read and on the parse. Looking up `request-id` in the headers needs none. Both versions below use `.with_raw_response`.

```python
# 0.x
raw = await client.messages.with_raw_response.create(...)
print(raw.headers["request-id"], raw.text)
message = raw.parse()

# 1.x
raw = await client.messages.with_raw_response.create(...)
print(raw.headers["request-id"], await raw.text())
message = await raw.parse()
```